Weeks after an award, a sales engineer asks a commodity manager whether a certain coating shop was even considered. The manager needs to show which quotes were in view at the moment of choosing and who had not answered.

Two required lists in the selection record answer this. In Anthropic's claude-for-manufacturing plugin, the `supplier-quote-request` skill writes that record when the buyer states a decision. `compared_bid_refs` lists every bid on screen when the decision was made. `not_responded` lists the suppliers with no bid at the time of the decision, and it is an empty list when every supplier responded. The supplier-bid contract's sample shows three compared bids and a full response:

```yaml
compared_bid_refs:
  - SRC-2026-10-14-PN-4471-B-BO/VEND-5120/1
  - SRC-2026-10-14-PN-4471-B-BO/VEND-5133/1
  - SRC-2026-10-14-PN-4471-B-BO/VEND-5141/1
not_responded: []
```

The manager checks whether the coating shop appears among the compared bids or among the suppliers that had sent nothing.